**Flaky integration test: it waits for idle, lists the Claude Managed Agents session's files once, and now and then the chart the agent saved isn't there. Is the agent failing?**

Not necessarily, because the test assumes a guarantee that doesn't exist. In Claude Managed Agents (beta), files written to `/mnt/session/outputs/` reach the session-scoped Files API list shortly after the agent finishes writing them, and that can be a few seconds after the session goes idle. A single listing at the moment of idle may therefore miss the chart.

Change the test so that, when the expected file is absent, it waits briefly and lists again. No further readiness check is needed after that, since a file that appears in the list has finished uploading.